**Say twenty sessions start at once on self-hosted Claude Managed Agents on Kubernetes. Do they all share one worker pod?**

No. Each session gets a sandbox pod of its own. Inside that pod runs a worker, the process that executes the agent's shell and file tools.

The component that hands out the pods is the dispatcher. It polls the Claude Managed Agents server for work and gives every session its sandbox pod, so twenty sessions mean twenty pods assigned by the dispatcher.

Both the dispatcher and the sandbox pods come from the `cma-sandboxes` Helm chart, one of two charts in the release archive, and they run in the namespace `cma`. The servers that the dispatcher polls belong to the other chart, `cma-server`, in the namespace `cma-server`.